A study coordinator is watching Claude work through a long protocol draft, and her director asks how much remains. She needs something more precise than a guess.

The clinical-trial-protocol skill in Anthropic's `anthropics/healthcare` repository tells Claude to track progress in two ways. After each step it updates `waypoints/intervention_metadata.json`, the file that holds the intervention's information and status, which the full workflow also checks to decide where to resume. It also shows progress indicators to the user, such as these:

```
Progress: 3/6 steps complete
Progress: 2/2 research steps complete
```

The first form counts against the six steps of a full protocol, and the second against the two research steps. The skill further asks Claude to give clear feedback on what is happening. The coordinator can report the latest indicator.